The pricing method for Anthropic's subagent benchmark on Claude Managed Agents (Claude Opus 5.5 and Claude Haiku 5.5, October 21 to 23, 2026) counts tokens at list prices and assumes 5-minute prompt caching. Long context pricing applies request by request, so each request's rate follows the length of its own prompt. Session runtime is left out of the totals. On the thinking side, the evaluation specified nothing, which left the default in force: thinking was on, and the model chose when to use it.